**Q: I've always pictured Claude Campus Ambassadors as students talking only to other students. Faculty and staff don't come into it, do they?**

They can, according to Charles Zuo of NYU. Zuo said that being a Claude Campus Ambassador in Anthropic's program "gave me the opportunity to spark meaningful conversations about AI, not just with students, but also with researchers, professors, and staff across campus." Zuo also described two aims that went together in those conversations: "It was exciting to help more people explore how Claude can support their work, while also advancing awareness around safe, responsible AI." This is one ambassador's account of the role at NYU.